The Open Targets connector for Claude serves technical users too: bioinformaticians, data engineers, machine learning engineers and R&D IT teams. These groups can use its access to the Open Targets Platform when they integrate Open Targets data with proprietary datasets, when they build internal data platforms and solutions, and when they train models on biological data.